# Worked example: following one click on a Claude Code deep link

Priya is on call when a deploy fails. Her machine already has Claude Code's link handler registered, and her runbook contains this deep link:

```text
claude-cli://open?repo=acme/payments&q=Investigate%20the%20failed%20deploy%20of%20payments-api.%0ACheck%20recent%20commits%20to%20main%20and%20the%20last%20successful%20build.
```

**The handoff.** Her browser passes the URL to the operating system. Because Claude Code registered `claude-cli://` as a custom URL scheme, much as an email client answers `mailto:` links, the operating system starts Claude Code in a new terminal window.

**The directory.** The `repo` parameter holds the GitHub slug `acme/payments`. Priya has a main clone and a worktree of that repository, which Claude Code tracks separately, since it records the path every time `claude` runs in a Git repository. Her latest run was in the worktree, so the session opens there, and the welcome header shows that path.

**The branch.** The worktree has a feature branch checked out. The prompt mentions main, but the link leaves the checkout alone, and the directory stays in the state it was in.

**The prompt.** The `q` parameter is decoded into the input box, with `%0A` turned into a line break:

```text
Investigate the failed deploy of payments-api.
Check recent commits to main and the last successful build.
```

Priya reads it, adds the name of the failing job, and presses Enter.

**The rules in force.** The worktree's permission rules and `CLAUDE.md` govern the session exactly as they do in any other session there. Claude Code can ask a user to trust the directory first.